The subdomain of a connector URL for a Claude Enterprise MCP tunnel has to match a route in each install of the tunnel stack. Docker Compose adds a second requirement: the subdomain must also be listed under `servers` in `config/tunnel-client.yaml`. When the name is unknown, the request doesn't reach the proxy. There are two fixes for a mismatch, which are to correct the connector URL or to add the route.